A contractor inherits a desktop app from another team and is told that "Zoom calls don't work in it." He is not yet sure whether the app hosts the meeting inside its own window or only hands users a link.

That question is the first check in the Meeting SDK macOS runbook of the Zoom plugin, a partner-built Claude plugin in the `anthropics/knowledge-work-plugins` repository. Under "Confirm Integration Surface", it says to confirm that the integration is a Meeting SDK embed path for macOS, and not only a REST `join_url`. The rest of the runbook concerns the embedded SDK, so the contractor settles this point first.

He also checks how the app is built. The runbook notes that wrapper platforms, namely Web, React Native and Electron, require extra runtime and bridge checks.